**Who runs the tool: client-side and server-side tools on the Claude API**

Anthropic supplies a set of ready-made tools for agents built on the Claude API, and each one runs on one of two sides. The side tells you how much work falls to your own code.

A client-side tool is a shared arrangement. Anthropic defines its name, its schema and the pattern in which Claude uses it, but the execution happens in your harness, meaning the application code that receives Claude's tool calls and acts on them. Anthropic provides reference implementations to start from. A server-side tool asks less of you: it runs entirely on Anthropic infrastructure, so you declare it in the `tools` parameter and Claude handles the rest.

The tools divide as follows:

- Client-side: bash, text editor and memory.
- Server-side: code execution, and web search / web fetch.
- Either side: computer use.

Bash illustrates the client-side arrangement well. It is meant for cases where Claude needs to execute shell commands. Claude emits a command, your harness runs it, and a reference implementation is available for that harness code.

Computer use is the one tool that crosses the line. It serves tasks in which Claude must interact with GUIs, web apps or other visual interfaces, which Claude does by taking screenshots and issuing mouse and keyboard commands. You can self-host it, in which case you run the environment, or you can use the Anthropic-hosted form.